Claude 3.5 Sonnet, acting as the LLM judge in the recorded run of the Claude Cookbook guide "Retrieval augmented generation" (July 2, 2024), graded on substance. An LLM judge is a model that compares a generated answer with a reference answer. It generally accepted answers from Claude 3 Haiku that were worded differently or that added detail without contradicting the reference. It rejected answers that left out a critical piece of the reference, even when everything else in them was accurate.